**Troubleshooting: unexpected nulls in Compliance API remote session messages**

These entries apply to `GET /v1/compliance/apps/sessions/remote/{claude_remote_session_id}/messages`, whose response consists of `data` (the entries), `next_page` and `session` (metadata).

*`sent_by_user_id` is null on a user-owned session.* This is common. The field identifies the human account that sent a turn on an agent-owned session, and it is often null on user-owned ones. A null there does not mean that the session's `user` sent the turn, so do not fill the gap with that account.

*`sent_by_user_id` is null on an agent-owned session.* Several people may take part in such a session. The field can be null when the turn cannot be attributed to one human account, for example because no sender was recorded.

*`sent_by_user_id` is null on a permission request or answer.* On these entries the field is set only where `decided_by`, the control field that says who answered, is `user`. An answer with `decided_by` of `service` or `none` therefore has no sending account.

*`session.started_by_user`, `session.user.email_address`, `session.claude_project_id` or `session.slack` is null.* All four are always null on this endpoint, whatever the session. The remote sessions list endpoint supplies `started_by_user` and `user.email_address`.

*`delivery.sender_session_id` is null.* This field belongs to a `delivery` object of type `session_notice`, which describes a notice from another remote session or from the server. When it is set, it holds the sending remote session's identifier with the `cse_` prefix. It is null when the server recorded no sender, or when the recorded sender is not a session identifier. The `notice_class` field gives the kind of notice, for example `session_message`, and can also be null.